# JSON and Markdown Waypoints Compared

The clinical-trial-protocol-skill in the anthropics/life-sciences repository stores its work in waypoints, files saved in a `waypoints/` directory as the protocol for a device or drug trial takes shape. Two formats are used, and they serve different readers.

| | JSON waypoints | Markdown waypoints |
|---|---|---|
| Written by | Steps 0 and 1 | Steps 2, 3 and 4 |
| Nature | Structured data for programmatic access | Human-readable protocol documents |
| Practical trait | Small (1-15KB), easy to parse and reference | Directly editable by users |

On the markdown side, Step 2 produces `02_protocol_foundation.md` (sections 1-6) and Step 3 produces `03_protocol_intervention.md` (sections 7-8). Step 4 produces two files: `04_protocol_operations.md` (sections 9-12) and `02_protocol_draft.md`, which concatenates the complete protocol. The individual section files are preserved alongside the draft to make regeneration easier.

Both formats carry the handoff between steps. Every subskill, meaning the instruction file that performs one step, is designed to read only from waypoint files and not from conversation history. A subskill is also meant to deliver its complete output in a single execution, to need no conversation context from earlier steps, and to be runnable standalone.

A data minimization strategy governs what each step holds on to. Every step summarizes aggressively, retaining at most the top 5-10 results, key facts and IDs such as NCT numbers and endpoint types, and a concise rationale of 2-3 sentences. Three things are dropped: raw MCP query results, which are not needed after analysis; the full text of FDA guidance, of which only excerpts and citations remain; and lower-ranked search results.